**Worked example: tracing one Claude Tag entry through an update**

Start with a stored allow entry in a Claude Tag Bundle. A domain entry names hosts and either allows or blocks Claude's network requests to them. The Claude Tag API that manages entries is in beta (header `experimental-claude-tag-2026-10-21`) and is open only to Claude Enterprise organizations.

| Field | Stored value |
|---|---|
| `id` | `apr_01Tk7mWb4XcQ9dF2yLs8Vn3e` |
| `match.hosts` | `["status.example.com"]` |
| `match.methods` | `["GET", "HEAD", "OPTIONS"]` |
| `action` | `{"type": "allow"}` |

The team now wants Claude to send `POST` requests to this host as well. With the Python SDK and an Enterprise Admin API key that has `write:claude_tag`:

```python
import anthropic

client = anthropic.Anthropic()

domain = client.beta.organization.claude_tag.bundles.domains.update(
    "apr_01Tk7mWb4XcQ9dF2yLs8Vn3e",
    bundle_id="capp_011CZkZjLP1cWxj5EtMmdgbq",
    match={"methods": ["GET", "HEAD", "OPTIONS", "POST"]},
)

print(domain.match.methods)
```

Follow each field through the call:

1. **ID.** It stays `apr_01Tk7mWb4XcQ9dF2yLs8Vn3e`, because an update edits the entry in place.
2. **Hosts.** The request omits them, and omitted fields hold their values, so `status.example.com` remains.
3. **Methods.** A list in the request overwrites the stored list rather than merging with it. All four methods are stored only because all four were sent. Sending `["POST"]` alone would have dropped `GET`, `HEAD`, and `OPTIONS`.
4. **Action.** It is still `allow`. Turning an allow entry into a block entry, or the reverse, takes more fields than this match-only request carries.

The new method list doesn't wait for fresh conversations. Within about a minute it applies to Slack threads that are already running and to threads that start later, so work in progress picks it up too.